**Q: Was there any tested scenario where refreshing the 5-minute cache beat the 1-hour cache on Claude Sonnet 5 or Claude Opus 5?**

Just one. On August 23, 2026, Anthropic measured keep-alive requests, which are `max_tokens: 1` calls that refresh the 5-minute prompt cache during a pause. Against the 1-hour setting:

| Pause pattern | Claude Sonnet 5 | Claude Opus 5 |
| --- | --- | --- |
| 5% of turns | 7.7% cheaper | no measurable difference |
| 10% of turns | about the same | no measurable difference |
| Every turn, 6 minutes or more | more expensive | more expensive |

The single win was narrow, and it had vanished at 10% of turns paused. On these two models, choose the 1-hour duration.